**Restoring usage for Claude Code from another app**

A developer working in Claude Code in a terminal or IDE can get usage back by switching to Claude in a browser, on Claude Desktop, or on the mobile apps and redeeming the offer there. This works because one Claude account shares its usage limits, so whatever is restored also counts in Claude Code. The detour is needed because those Claude Code environments don't currently have the "Reset for free" button for a limit reset, the offer occasionally given to eligible plans.